**`input_transformations`: presence and emptiness**

`input_transformations` is an array in Claude API responses, placed next to `usage`. Two conditions make it appear: the request sends the beta header `anthropic-beta: thinking-binding-controls-2026-08-01`, and the model supports thinking, as `claude-opus-5-6` does. Its entries record thinking blocks from your history that the API dropped, along with invalid blocks that it allowed to reach Claude. When neither of those things happened, the array is still there but has no entries.